**Spend first on what cheapens the remaining runs**

A change that lowers the price of each subsequent eval run stretches limited measuring funds, so it goes to the front. For a Claude API workload whose run cost is dominated by input tokens, caching is such a change. Should funds still fall short, fewer tasks are run, while the current setup continues alongside the candidates as the baseline and is never cut. Together these moves fit a measured latency search, a comparison of many speed changes, into a small budget.